Unless a Claude Platform workspace is on Legacy Zero Data Retention (ZDR), using Anthropic-managed storage or Enterprise Frontier Safeguards means that its prompts and responses get a misuse check. Systems do this step entirely on their own, with no human seeing the content. It leaves no `anthropic_access` event, which is the record Access Transparency keeps of human views at Anthropic. This step is Anthropic's automated safety monitoring.